After caching the prompt and trimming output, a restaurant-supply ordering agent on the Claude API finishes most orders noticeably sooner. Chefs still complain, because the rare order drags on and nothing in the tuning prevents it.

Levers such as caching, fewer tokens, effort and model choice shorten the typical task and its p90 (the time that 90 percent of tasks finish within). None of them bounds the slowest tasks, the p99. That job belongs to limits, retries and hedges.

One such limit is a stop: a cutoff enforced by the code or the API, such as a task timeout, a cap on calls per task or `max_tokens`. A stop should sit above what healthy tasks need, and placed there it rarely moves p50 (the median) or p90. The developer therefore judges it on the worst case, and does not call it a failure when the median chart stays flat.